A deck, a facilitator guide, and a learner workbook are what a trainer has in hand after collecting every piece of the material for leading colleagues through the 4D Framework. Together, these three items form the complete Train the Trainer kit of the Claude Academy course AI Fluency for pK-12 Train the Trainer.